**Spotting `code_execution` in a request**

Seeing the `code_execution` tool in a Claude `/v1/messages` request signals that containers are involved and that data can be kept for as long as 30 days. That retention places the work outside zero data retention (ZDR), whether Legacy or the beta Enterprise Frontier Safeguards version, and outside HIPAA readiness. A platform feature that sits on those containers, and so takes "No" ratings on both counts, is programmatic tool calling.